Owen has just inherited a garden center's support chatbot from a colleague who left. He wants Claude to help him learn how it is set up, but he is nervous that a careless request in his first week could wipe out an agent or its training material.

The Chatbase MCP server, which connects Claude to a Chatbase workspace, leaves access to the user. Permissions are chosen per resource, and read-only access is supported, so Owen can let Claude look at agents, sources and conversations without changing them. Delete and export are off by default. The server does list tools such as `chatbase_delete_agent`, `chatbase_delete_source` and `chatbase_export_conversations`, but deleting and exporting stay off unless he enables them. Later he can grant more access to the specific resources he wants Claude to edit.